A regional ferry operator has an agent that rebuilds its seasonal timetables. The developer keeps a hand-written lookup table of tool rules and uses it to guess, after each run, whether an action was permitted and why. The table drifts whenever someone edits the agent.

Claude Managed Agents already records both answers on the tool-use event itself. `evaluated_permission` holds the result of the permission check: `"allow"`, `"ask"` or `"deny"`. The `evaluation` object names, in its `type`, the permission policy that produced the result, such as `always_allow`, `always_ask` or `auto`:

```json
{
  "evaluated_permission": "ask",
  "evaluation": { "type": "always_ask" }
}
```

This excerpt says that the call paused for approval because its policy was `always_ask`. The lookup table can go, with two cautions: `evaluation` appears on most events, not all, and `evaluated_permission` is absent on some `agent.custom_tool_use` events.